In Anthropic's samples for Claude Platform OAuth (beta, subject to change), the `href` attribute of a Claude button names a route on the developer's own back end rather than an Anthropic address. The sign-in button points to the route that starts the sign-in, and the Linked billing button points to the route that starts the approval. The opening tags of the two samples are:

```html
<a class="claude-button" href="/auth/claude">
<a class="claude-button" href="/claude/billing/link">
```